**An agent with a research phase and a writing phase**

Picture an agent on Claude Opus 5.6 that gathers material with one tool set, then drafts under a different system prompt. If its loop runs on a message thread (beta), neither value may change between turns. One design gives each phase a beta tool runner of its own, each with a new thread. Another disables threading at creation, for example `toolRunner({ ..., thread: false })` in TypeScript. If the second phase inherits the first phase's messages, remove every `thinking` and `redacted_thinking` block, since the change invalidates them on this model and can produce a 400.